**A conversation about what to log for fallback credit**

Two engineers were adding logs to a Claude API client that calls claude-sonnet-5-6 with the fallback credit beta, `fallback-credit-2026-07-01`. After a refusal, the client retries on a permitted fallback model with the refusal's token to earn a cache credit.

"Is logging failures enough?" Priya asked.

Tomas said it wasn't. "A retry can succeed and still have its cache billed as a write. Record `usage.fallback_credit.status` on every success. When it's `not_applied`, record `reason` too, because that names the check that failed. A corrected retry can often still redeem within 5 minutes."

"And `redeemed` means no write charges?"

"It means less than that. Only the part that the first model read from its cache gets credited, so don't alert just because writes appear next to `redeemed`."

Priya turned to failures and wondered how to group the 400s.

"By prefix," Tomas said. "Every token error starts with `fallback_credit_token:` and is a 400 `invalid_request_error` unless it's documented as something else. A 400 without the prefix is the fallback model's own validation, so file it separately."

"For mismatch errors I'll log both bodies."

"Log both `anthropic-beta` headers as well. If a beta goes out on just one of the two requests, the match can fail with the same message that a body difference produces, and a body diff would show nothing. The two requests should send the same betas. When those agree and the API still reports a mismatch, check whether our code removed thinking blocks."